**Getting the Claude Code VS Code chat panel to stop denying dangerous removals by default**

In the Claude Code VS Code extension, the chat panel by default denies critical-path removals like `rm -rf ~`: in `auto` mode unless the classifier decides, and in `bypassPermissions` mode unless a `PermissionRequest` hook allows them. To be asked in `bypassPermissions`, or to let the classifier decide in `auto`, the panel needs `CLAUDE_CODE_DISABLE_DANGEROUS_RM_TIMEOUT` set to `1`. Edit VS Code's user `settings.json` as follows and begin a new conversation afterward:

```json
{
  "claudeCode.environmentVariables": [
    { "name": "CLAUDE_CODE_DISABLE_DANGEROUS_RM_TIMEOUT", "value": "1" }
  ]
}
```

The key that carries the variable is `claudeCode.environmentVariables`.